**Is there a way to work with RingCentral Team Chat from inside Claude, instead of jumping back and forth between tabs?**

Yes. The Claude marketplace lists a plugin called RingCentral Chat, which connects Claude to RingCentral Team Chat. Once it is added, you can keep up with team communications, manage teams and organize your workspace from within Claude, with no tab switching. Its listing describes the goal as streamlining daily workplace communication, team management and workspace organization. The integration is currently in Beta, so its features may still change.